**Briefing: the ThoughtSpot Spottercode plugin**

ThoughtSpot Spottercode is a plugin listed in the Claude marketplace, at claude.com/marketplace/plugins/thoughtspot-spottercode. Its subject is ThoughtSpot developer documentation. The listing describes it in one line: "ThoughtSpot developer documentation — search Visual Embed SDK, REST API v2, and developer guides". Those are the three bodies of material that the plugin lets a user search. The listing page carries an "Add to Claude" link.

Four items appear under the listing's heading "What's included". The first is a connector, the part of the plugin that links to an outside address. It is named Spottercode, and the address it connects to is spottercode.thoughtspot.app. The plugin's full name, ThoughtSpot Spottercode, therefore differs slightly from the connector's name, which is the single word Spottercode.

The other three items are listed after the connector, and each has a name that starts with "get-" and ends with "-reference":

- get-developer-docs-reference
- get-rest-api-reference
- get-visual-embed-sdk-reference

Each of the three is described as guidance. The most general one is get-developer-docs-reference, whose description reads "Guidance for searching general ThoughtSpot developer documentation". Its two companions carry the names of specific ThoughtSpot developer interfaces, the REST API and the Visual Embed SDK, while the description of get-developer-docs-reference names no single API or SDK.